Anthropic's programmatic tool calling is a managed form of sandboxed execution, built around an opinionated Python environment tuned for Claude. Container management, code execution and secure tool call communication are all handled by Anthropic. It is safe and secure by default and switched on with a tool definition, leaving no infrastructure to run. Pick it when you're on a supported platform and model, such as Claude Opus 5.5 on the Claude API with `code_execution_20260120` or later, and don't need your own execution environment. Claude Haiku 4.5 doesn't support it.